**Plugins register new tools at runtime, and we run Claude on two platforms. How do I hand a running conversation a tool that didn't exist at the start?**

Where the beta header `inline-tools-2026-09-15` is available, define the tool in an appended system message. The same method covers a tool whose schema has changed:

```json
{
  "role": "system",
  "content": [
    {
      "type": "tool_addition",
      "tool": {
        "type": "tool_definition",
        "definition": {
          "name": "lookup_order",
          "description": "Look up an order by its ID.",
          "input_schema": {
            "type": "object",
            "properties": { "order_id": { "type": "string" } },
            "required": ["order_id"]
          }
        }
      }
    }
  ]
}
```

On a platform without that header, add the newly discovered tool to the end of `tools` with `defer_loading: true`. That isn't a change for the prefix check on models with preserved thinking. Then offer it by name in a `tool_addition` block, sending the beta header `mid-conversation-tool-changes-2026-07-01`.